**Chats got sluggish after we turned on our capture-only Inference hooks server. It never denies anything, so where is the delay coming from?**

Check whether it saves before it answers. With Inference hooks (Claude Enterprise only), a governed request waits for your AI security server's verdict, so a write placed ahead of the reply becomes waiting time for the user. Return `{"action": "allow"}` first and persist afterward, which keeps your round trip out of the user's critical path. In Python, inside a `BaseHTTPRequestHandler` subclass:

```python
def do_POST(self):
    frame = self.rfile.read(int(self.headers.get("Content-Length", 0)))
    verdict = b'{"action": "allow"}'
    self.send_response(200)
    self.send_header("Content-Type", "application/json")
    self.send_header("Content-Length", str(len(verdict)))
    self.end_headers()
    self.wfile.write(verdict)
    save_frame(frame)  # your own storage function
```

This handler accepts unsigned requests too, so add signature verification before you enforce.